Acceptance of appended system-level context depends on the primary model of a Claude Managed Agents (beta) session. With a model that supports it, an integration can add privileged context that takes effect on the accompanying turn and stays in force for all subsequent turns; the event for doing so is `system.message`. With an unsupported primary model, the event is turned away, and the API identifies the rejection as `model_does_not_support_mid_conversation_system`.